`evaluated_permission` is the value to check when confirming a subagent's tool calls in Claude Managed Agents (beta). Answer each call whose value is `ask` at the moment its own event arrives on the primary stream, the session-level event stream. This is safer than answering from the IDs in a `session.thread_status_idle` event's `stop_reason.event_ids`, because a `user.tool_confirmation` for a call whose event hasn't arrived can return a 400 error. The field is `evaluatedPermission` in Java and PHP, and `EvaluatedPermission` in C# and Go.